Financial Advisors, a plugin on the Claude marketplace, has a listing that names six uses. In the order given, they are Pre-Meeting Prep, Post-Meeting Follow-Up, Portfolio Rebalance Review, Estate Brief, Tax Brief, and Compliance Check. Each of the six appears with one example prompt showing the kind of request an advisor could type.